# Postmortem: `terraform init` Stopped After a Refactor

**Summary.** An engineer moved the resources for Claude Managed Agents out of the root module and into a child module. The project uses the Anthropic Terraform provider, which is in beta. On the next run, `terraform init` tried to fetch `hashicorp/anthropic` and stopped.

**Cause.** The root module still declared the provider correctly, with `source = "anthropics/anthropic"` and `version = "~> 0.3.0"` (the newest minor version on the Terraform Registry goes in that place), plus a string variable `organization_id` feeding `provider "anthropic" { organization_id = var.organization_id }`. The new module had no `required_providers` entry of its own. Every module that uses the provider must repeat that entry, and without it Terraform looks for `hashicorp/anthropic`.

**A fix that was rejected.** Someone proposed searching the Registry for any provider with a matching name. The team declined: `anthropics/anthropic` is the single official provider, and a provider executes with the user's credentials, so a look-alike is never acceptable.

**The fix that was applied.** The child module gained this block, with no `version`, because the version constraint belongs in the root:

```hcl
terraform {
  required_providers {
    anthropic = {
      source = "anthropics/anthropic"
    }
  }
}
```

**Follow-ups.**
- New modules include the entry above from their first commit.
- `.terraform.lock.hcl` is committed to version control.
- All machines run Terraform 1.11 or later, the versions that write-only secrets need.